`organization_name` and `repository_name` on the Compliance API activities `claude_github_integration_created` and `claude_github_integration_deleted` refer to GitHub. `organization_name` is the name of the GitHub organization, and `repository_name` is the name of the GitHub repository, that the integration is connected to, or was connected to in the case of the `deleted` activity. `GET /v1/compliance/activities` supplies these optional, nullable strings only when the names are known.